**Q: I'm new to using MCP servers with Claude Code. How do I find out that one needs me to sign in, and what happens if a call gets rejected for auth partway through?**

Claude Code 2.1.193 addressed both situations. It added a startup notice that appears when MCP servers need authentication, and the notice points you at `/mcp`, the interactive menu for MCP servers.

For rejections during a session, the same release improved authentication through `headersHelper`, the MCP auth helper. When a tool call returns 401 or 403, the helper now re-runs and Claude Code reconnects automatically. That second improvement concerns servers that use `headersHelper` for their auth.